**Status 200, but the request went nowhere**

*First week with `claude-fable-5-2`. One call returned HTTP 200, yet the task wasn't done and nothing carried on. What should I look at?*

Read `stop_reason` in the response. Safety classifiers on Claude Fable 5.2 may decline a request, and the Claude API reports that as HTTP 200 with `stop_reason: "refusal"`, not as an HTTP error. With the JSON response in a shell variable:

```bash
echo "$response" | jq -r '.stop_reason'
```

Nothing carried on because refusal fallbacks, which re-run a declined request on another model within the same call, are opt-in. A request without the `fallbacks` parameter simply stops when it is declined. Opting in takes that parameter plus its beta header, for example `anthropic-beta: server-side-fallback-2026-07-01`.